**`claude_project_id` on Claude Meetings assistant activities**

`claude_project_id` is an optional string, possibly null, on three activities in the Claude API's compliance feed (`GET /v1/compliance/activities`): `meeting_assistant_started`, `meeting_assistant_stopped` and `meeting_assistant_updated`. It holds the tagged ID of the Claude project that the meeting's notes are written to, such as "claude_proj_01HX...". The field is absent when the Claude Meetings assistant was not tied to a project. On a started record, that happens when the start failed before the assistant was tied to one.